Detecting the final turn of an agent on the Claude API gets easier with the SDK's beta tool runner, so it is no reason to hand-write the loop. The runner stops yielding once Claude makes no more tool calls, and whichever message came last is the answer. Code that has no need to step through the turns can use the one-shot form found in most SDKs, named `runner.until_done()`, `runner.runUntilDone()` or `RunToCompletion()`.